Mei's research dashboard has one panel per helper agent, and she wants each helper's output in its own panel. She enabled `include_partial_messages=True` in the Python Agent SDK's `ClaudeAgentOptions` and sorted the incoming partial updates by `parent_tool_use_id`. Everything landed in a single bucket.

This is the defined behavior. In the Python Agent SDK, a partial update arrives as a `StreamEvent`, and `StreamEvent.parent_tool_use_id` is always `None`. The SDK emits stream events for the main session only, so none of them belongs to a subagent, an agent spawned through the Agent tool.

To attribute output to a subagent, Mei should use complete messages such as `AssistantMessage`. She can keep `StreamEvent` for the live view of the main session and fill the subagent panels from the complete messages.